**Checking whether prompt caching is working**

When less than about 80% of an agent loop's input comes from the cache, something is probably breaking it. For comparison, Anthropic's look at one full day of real Claude Platform traffic put the median at 84%, while the best tenth of loops reached at least 94%. A well-built loop that is deep into a task has under 1% of its input billed at full price. These figures describe the cache-read share, the measure of how well prompt caching is performing.